# Troubleshooting Code Review: four surprises that are expected behavior

These entries cover Code Review, the Claude feature for Team and Enterprise plans that reviews GitHub pull requests.

## The pull request has a note but no inline comments

Look at the check run named **Claude Code Review**. When its title reads **Code review found no issues**, the review posts a note where findings would otherwise appear. Treat that result with care: Code Review uses AI and may miss problems, so an empty result doesn't establish that the code is secure or free of errors.

## The review reported bugs, but it didn't block the pull request

A review on its own neither blocks nor approves a pull request. If the result should determine who has to approve, use a Claude Approvals policy file.

## There is no model selector in the admin settings

None exists. Code Review decides which Claude models its reviews run on. When reviews seem too light or heavier than needed, adjust the review level, the setting that controls thoroughness. The levels are Quick, Standard, and Deep.

## The organization has the right plan, but Code Review isn't available

The plan is only one requirement. Code Review is unavailable when the organization has Zero Data Retention enabled or has the HIPAA configuration applied. Organizations that use customer-managed encryption keys (CMEK) can't use it yet. Separately, Anthropic's Business Associate Agreement (BAA) doesn't cover Code Review.